**Nested arguments that prose struggles to convey**

An invoicing tool might accept a customer object containing an address object, plus strings that need an exact format. Write a clear `description` first, since that matters most in a Claude API tool definition. If the inputs are complex, nested or format-sensitive, concrete samples can then demonstrate correct use to Claude. Those samples are input objects validated against the tool's schema, and they are supplied as an array in the optional `input_examples` field, next to `name`, `description` and `input_schema`.